# Timeline: Qualified Health's Path to the University of Texas System

Anthropic's case study on Qualified Health gives only one calendar date, the end of 2026. The other stages below are undated.

**Before Qualified Health.** Justin Norden, MD, is both a physician and a computer scientist. His previous company focused on algorithm safety and trust in high-risk environments, and it was acquired for autonomous vehicle applications.

**Founding.** Norden started Qualified Health so that health systems could deploy AI safely and at scale in clinical as well as administrative operations. His background shaped the approach, which centers on the infrastructure needed to monitor, validate and govern how AI performs in high-risk healthcare settings.

**Building on Claude.** The company built its patient-identification platform with Claude Sonnet 4.5. The choice of Claude followed a structured evaluation of several models and rested on how accurately it extracted clinical information, how well it minimized hallucinations, and whether its outputs were fully traceable to source data. Norden said that in the company's evaluations for this work, Claude performed best at identifying the right clinical signals, avoiding errors and making outputs referenceable.

**The UT System partnership.** The relationship began while Dr. Peter McCaffrey was expanding his AI leadership role at the University of Texas Medical Branch (UTMB). The institution wanted a partner that could help it move fast and demonstrate real value, not just run interesting experiments. McCaffrey explained, "At this stage, we need true examples where AI is deployed in practice and it brings value to care because that is our mandate."

**By the end of 2026 (planned).** Qualified Health and the UT System intend to take their screening beyond cardiology into primary care, vascular, GI, rheumatology and neurology.